`allowed_hosts` (Java, PHP: `allowedHosts`; C#, Go: `AllowedHosts`) is the host list that Claude Managed Agents (beta) consults at session creation when an environment uses `limited` networking. If the agent declares a Model Context Protocol (MCP) server whose host is missing from that list, the session is not created and the request fails with a 400 error. The check is skipped when `allow_mcp_servers` is `true` in the environment's networking.